Priya maintains an API gateway at a logistics company, and a colleague has sent her a link to SEP-2243 as the definitive rulebook for MCP headers. Before she builds validation on it, she wants to know whether it still describes today's protocol.

SEP-2243, titled "HTTP Header Standardization for Streamable HTTP Transport", is a Standards Track proposal for the Model Context Protocol (MCP). The MCP Transports Working Group created it on 2026-02-04, and its status is Final. A Final SEP is preserved as a historical record of the design as it was accepted, so protocol changes made after finalization do not appear in it. Priya can read SEP-2243 to understand the accepted design and its reasoning, but for authoritative requirements she should check the current MCP specification and its changelog.